Westlaw Deep Research is the starting point, not the planned limit, of what CoCounsel Legal subscribers can reach from Claude. Further CoCounsel Legal capabilities are to be added over time, a statement about the future that comes from the README of the CoCounsel Legal connector. At launch, Deep Research is the capability that this connector offers.